Working Group (WG) Lead and Interest Group (IG) Facilitator are community leadership roles in the Model Context Protocol project, defined in SEP-2148 (MCP Contributor Ladder, created 2026-01-15, status Final). Their focus is facilitation and coordination, not merge authority, and they do not require Maintainer status. SEP-2148 does not hold the full governance rules for these groups. Participation tiers, the decision-making process, meeting requirements and the group lifecycle are defined in the companion proposal SEP-2149: MCP Group Governance and Charter Template.